**How to prune unused skills in Claude Code with /skill-doctor**

Claude Code can load skills, and every skill that loads takes up room in the conversation. That room is called context. A loaded skill occupies its share of context even when it goes unused, so removing skills you don't need frees room. According to the Claude changelog, the `/skill-doctor` command now reports the information needed for that cleanup.

**Step 1: Run the command.** Enter it in Claude Code:

```
/skill-doctor
```

**Step 2: Find the unused skills.** The command lists which of the loaded skills go unused. These are the candidates for removal.

**Step 3: Check what each one costs.** The command also lists each skill's cost in context, meaning how much room in the conversation that skill takes up.

**Step 4: Prune the skills you don't need.** Read the two pieces of information together. A skill that goes unused, and that you have no need for, is taking up context for nothing and can be removed.

The command's job is to show which skills to remove. Without such a list, you would be left guessing which loaded skills were sitting idle and how much of the conversation each one occupied.